For months Grace typed commands sloppily in her Claude Code terminal session and got away with it: `/hepl` followed by `Enter` opened help. After an update, the same keystrokes give her this:

```text
Unknown command: /hepl. Did you mean /help?
```

Her installation isn't broken; the behavior changed. Before v2.1.236, pressing `Enter` while the command menu listed a near match for the typed name made Claude Code run that match, so `/hepl` ran `/help`. From v2.1.236, an interactive terminal session no longer runs the near match on that keypress. Claude Code reports the unmatched name, suggests the closest command name or alias that the menu lists, and runs nothing.

Grace can run the suggested name, or type `/` and part of the name to see which commands are available in the session before she submits.